Middleware in the Anthropic SDK, also called an interceptor, is a hook for developer-written code. The SDK runs that code at two moments around an API request to Claude: once before the HTTP client sends the request, and again after the HTTP client receives the response. Both names, middleware and interceptor, refer to this same hook.